Parsing an earnings transcript, bringing a financial model up to date with new guidance and drafting a research note are three steps that Anthropic set out to speed up with Claude. Among the five finance plugins that Anthropic announced for Cowork in "Cowork and plugins for finance," the one that covers these research workflows is the equity research plugin.